Tobias writes a reporting agent that connects over HTTP to several protected Model Context Protocol (MCP) servers, and he would like it to renew its access without prompting the user each time. A colleague suggests adding one extra permission name to every sign-in, for every provider.

The name in question is `offline_access`, a scope relevant to clients that want refresh tokens. In the MCP authorization specification (version 2026-07-28), such a client MAY add `offline_access` to the `scope` parameter of its authorization requests and token requests when the authorization server's metadata contains it in `scopes_supported`.

So Tobias reads the metadata of each authorization server (the party that issues tokens) first and adds `offline_access` where `scopes_supported` lists it. The step is optional. Even with the scope requested, his agent MUST NOT assume it will receive a refresh token, since that decision stays with the authorization server.